**Q: Reddit MCP Buddy gives me 100 requests a minute out of the box in anonymous mode, correct?**

That isn't what the plugin claims. The Claude marketplace listing for Reddit MCP Buddy, a plugin for browsing Reddit in Claude Desktop, calls it "Rate Limit Optimized" and gives the figure as "Up to 100 requests/minute with authentication." Two qualifiers matter there. The number is a ceiling, since the wording is "up to," and it applies with authentication. The listing separately says the plugin works instantly in anonymous mode with no API keys, but it ties the 100 requests per minute figure to authenticated use, so you shouldn't count on that rate when running anonymously.